On a registration form, "Sign up with Claude" reads naturally, while a returning-user screen might prefer "Log in with Claude", "Sign in with Claude" or "Continue with Claude". A profile page might suit "Link your Claude account" or "Link your Claude identity" better. The choice is open: those four "with Claude" wordings and two "Link your Claude" wordings are all listed for one control, the Claude sign-in button of Claude Platform OAuth, which is in beta and can change.